Counting how often each product name comes up in Claude's connector traffic, a cosmetics brand's analyst gets suspiciously low totals. Her script reads tool arguments and the first piece of each tool result.

In some organizations, Claude can pass connector text through a file instead of writing it in the conversation. Remote session transcripts from the Compliance API (Claude Enterprise only) then normally place that text in extra `text` entries at the end of the `tool_result` block. The first line of an entry shows the direction:

- `[Text from file sha256:<hash>:<path>]` introduces text sent to a connector.
- `[Text from file <path>]` introduces a connector result saved to a file.

The script should scan tool inputs and every entry in tool results. Totals may still be incomplete, since entries can be missing. Transcripts of local sessions, which run on users' machines, do not include them.